# Troubleshooting: the tool picker has no entry for nested sessions

**Applies to:** administrators of Code, the embedded Claude Code interface in Claude Desktop on third-party (3P).

**Symptom.** You want Claude to stop starting nested sessions, which are separate sessions that Claude starts for a task. You open the tool picker in the in-app configuration window or in the Enterprise Admin Console and find nothing to select for them.

**Cause.** Neither picker lists the two tool names involved:

```text
mcp__ccd_session__start_session
mcp__ccd_session__hand_off_to_session
```

Both names belong in `disabledBuiltinTools`, the key that removes tools, and they have to get there by another route.

**Fix, by where your devices get their configuration**

* *In-app configuration window:* import your full configuration as JSON with the two names added to `disabledBuiltinTools`.
* *Enterprise Admin Console:* use the same JSON import, and begin with the current configuration. An import in the console replaces the configuration, so the JSON must be your full configuration with the names added.
* *MDM profile:* add the names to `disabledBuiltinTools` in the profile.
* *Bootstrap server:* add the names to `disabledBuiltinTools` in the server's response.

**Follow-up report: "I asked Claude for a nested session and it couldn't start one."** That's the intended result. With both names disabled, Claude can't start a nested session when a user requests one, and it can't start one from inside a nested session either.